Shooting has wrapped at a documentary production company, and Claude no longer needs to search the rented footage archive from Slack. The producer might license the archive again next year and asks the developer whether access can be cut now and restored later.

Cutting it is simple. The archive login is a credential in a Claude Tag Bundle, which holds secrets for outside services, and deleting the credential ends the access that it gave Claude within about a minute. The Claude Tag API, in beta for Claude Enterprise organizations only, deletes it with a `write:claude_tag` key; a read-only credential is deleted in claude.ai.

Restoring takes preparation, because a deletion can't be undone. Adding the credential again requires the company's own copy of the secret, and no API response contains it. The secret also still works at the archive service after the deletion.